**POST versus GET on `/v1/sessions/$SESSION_ID/events`**

`/v1/sessions/$SESSION_ID/events` carries traffic both into and out of a Claude Managed Agents session, and the HTTP method sets the direction. A POST whose body has an `events` array sends client events in. A GET retrieves the session's events. Both cURL calls use `HEADERS`, a bash array with `Content-Type`, `x-api-key`, `anthropic-version: 2026-10-21` and `anthropic-beta: managed-agents-2026-04-01`, since the feature is in beta.

```bash
# Send
curl -X POST https://api.anthropic.com/v1/sessions/$SESSION_ID/events "${HEADERS[@]}" \
  -d '{"events": [{"type": "user.message", "content": [{"type": "text", "text": "Lint the repo"}]}]}'

# Retrieve
curl https://api.anthropic.com/v1/sessions/$SESSION_ID/events "${HEADERS[@]}"
```